One review comment keeps reappearing round after round while a team tunes its Claude-powered app against an eval. Elsewhere, cases in a particular language trail the rest whichever feature was edited. In a third set of transcripts, the model misses material that the artifact already contains. These look like unrelated problems, yet each points to how the artifact is organized. Any of them is enough for `/claude-api hillclimb` to place a failure in the structural bucket.